**Q: Bearer token or API key on standard input with `ant`: which flag, and any catch?**

The `ant` CLI for the Claude API has one global flag for each credential. `--api-key-stdin` takes an API key from standard input, and `--auth-token-stdin` takes a bearer token.

The catch is that either flag consumes everything on standard input. Normally `ant` can accept a JSON or YAML request body there, but once the credential uses that stream, the body has to be supplied through flags:

```bash
ant beta:agents create --api-key-stdin \
  --name "My Agent" \
  --model '{id: claude-opus-5-6}' < key.txt
```

In this example `key.txt` holds the key, while `--name` and `--model` carry the request fields. Swap in `--auth-token-stdin` when the file holds a bearer token.